**Claude Code Security scanning activity types**

`claude_code_security_center_config_updated`, `claude_code_security_scan_created`, `claude_code_security_scan_cancelled` and `claude_code_security_scan_run_updated` are values of the `activity_types[]` filter on Anthropic's Compliance API endpoint `GET /v1/compliance/activities`. The first is recorded when Claude Code Security Center scanning is enabled or disabled for an organization. The second marks a scan being started. The third means in-flight scans were cancelled for a project. The fourth concerns a single scan run that was archived, unarchived, or resumed after a billing pause.

```
GET /v1/compliance/activities?activity_types[]=claude_code_security_scan_created
```